An extraction job turns toxicology papers into database rows by sending the Claude API a schema that the output must match. Fallback is configured, so the developer removed the branch that handles declined requests and passes every result straight to the JSON parser. One night the parser crashes on a response with nothing to parse.

Fallback sends a request to another model after a refusal, a response where a safety classifier declined and `stop_reason` is `refusal`. It isn't guaranteed for requests with a schema: with structured outputs or strict tool use, some cases end in a refusal with no fallback attempt. The refusal check therefore stays, even with fallback set. In the Python SDK:

```python
if response.stop_reason == "refusal":
    details = response.stop_details
    explanation = details.explanation if details else None
    print(explanation or "This request was declined.")
```

Only responses that pass this check should reach the parser.